**Q: Does the name I give an MCP tunnel matter? Can I leave it blank and go by the hostname?**

The name can't be blank, since it is required. In the Claude Console, click **New tunnel** on the **MCP tunnels** page, type the name in the **Create tunnel** dialog box, and click **Create tunnel**. The Console provisions the tunnel and opens its detail page.

Choose something recognizable, because the name identifies the tunnel in three places: the tunnel list, the detail page, and the agent MCP server picker. The domain is separate and assigned automatically, in the form `abcd1234.tunnel.anthropic.com`. MCP tunnels on Claude Platform are in research preview, and creating one takes the admin role in your organization.